A mobile developer at a tutoring startup is adding small-group sessions to the company's iPhone app, and he can't tell which object makes the groups and which one runs them. In the Zoom iOS SDK, breakout rooms (a meeting's smaller groups) are handled by two helpers. The Breakout Rooms reference in the Zoom plugin, in Anthropic's knowledge-work-plugins repository, shows how to get them:

```objc
#import <MobileRTC/MobileRTC.h>

MobileRTCMeetingService *meetingService = [[MobileRTC sharedRTC] getMeetingService];

MobileRTCBOCreator *boCreator = [meetingService getCreatorHelper];

MobileRTCBOAdmin *boAdmin = [meetingService getAdminHelper];
```

The SDK is imported as `<MobileRTC/MobileRTC.h>`. Both helpers come from the `MobileRTCMeetingService`, so he obtains that first with `[[MobileRTC sharedRTC] getMeetingService]`. Calling `getCreatorHelper` on it returns a `MobileRTCBOCreator`, which is for creating rooms. Calling `getAdminHelper` returns a `MobileRTCBOAdmin`, which is for managing rooms. An app that both creates and manages rooms fetches both.